**Split times for a whole marathon field**

A race-timing company lets organizers ask questions such as "what was the median finish time per age group?" Its first build pastes the full results table into the prompt, so thousands of rows are billed as input to obtain a few numbers.

Claude Platform has a better route: the Files API plus code execution. The results file is mounted through the Files API, Claude computes over it in the code execution sandbox, and only the answer enters the context.

Two conditions limit the saving. When there is nothing to extract or compute, the sandbox round-trip only adds tokens, so it should be skipped; a congratulatory note for the winners needs no computation, for example. Sandbox container time also bills hourly beyond a free allowance, which belongs in the cost comparison alongside tokens.